A private advisory doubles as the emergency security reporting mechanism of the Model Context Protocol (MCP) project. Actively exploited vulnerabilities and severe incidents are reported by opening one on the affected repository, at `github.com/modelcontextprotocol/<repo>/security/advisories/new`. The report should open with a statement that the vulnerability is being actively exploited or that an incident is under way.